**ai.tres.finance**

The address ai.tres.finance belongs to the hosted TRES Finance MCP server, where MCP stands for Model Context Protocol. It is the server reached by the TRES Finance Plugin for Claude Code. For questions about privacy, the policy is at https://tres.finance/privacy-policy/, and on the matter of usage telemetry, the plugin's marketplace listing says that none is collected.